A veterinary-clinic scheduling startup wants its agent's tools to run on machines that the team manages. The lead developer has unpacked the release archive for the company's agent server and needs to know which program registers those machines with it.

On a self-hosted Claude Managed Agents server, that program is the admin CLI, `cma-server-admin`. Its `bootstrap` subcommand creates two things for workers that you run yourself: an environment, which a session names by ID and which workers serve, and an environment key, which is one of the worker's settings. The Claude Console is not the place to create them.

The CLI sits at the top of the release archive, so the developer changes into that directory and runs it there, piping in the server API key:

```bash
echo "$ANTHROPIC_API_KEY" | ./cma-server-admin bootstrap \
  -base-url http://127.0.0.1:8400 -name my-env -key-file -
```

The address shown suits workers on the machine that runs the quickstart stack.